Robin is a workplace platform that teams use to manage desks, rooms and hybrid office schedules, and to optimize how their workplace is planned and used. In the Claude marketplace it is listed as "Robin (Workplace)". That integration connects Claude to an organization's workplace, so users can book desks and plan how their office is used by asking in plain language.